**Timeline: one row in the claude-for-manufacturing quality register**

The claude-for-manufacturing plugin (repository anthropics/claude-plugins-official) keeps one register row per NCR, defined by the quality register record contract and displayed on the Quality Register page. These are stages such a row can pass through.

**Creation.** The `ncr-writeup` skill writes the NCR and creates the row. If the NCR is not yet `approved`, the row's `status` is `awaiting_approval`. The page counts it under *awaiting approval* and keeps it out of *open*, and the row displays the draft state.

**Later writes.** `root-cause-capa` adds the investigation fields when it drafts the 8D, and `ncr-writeup` may update the row again. Every such update replaces the entire row, since `ArtifactData` `set` swaps out the whole stored document. To avoid losing data, the contract has the writing skill read the existing row first and carry forward each field it does not own.

**Closure.** `ncr-writeup` closes the row on the user's word. Once `status` is `closed`, two fields that may otherwise be null become required: `closed_at`, a timestamp with zone for when the user said to close it, and `closed_by`, a string naming who said so, as they gave it. In the contract's sample row, whose `status` is `open`, they look like this:

```yaml
closed_at: null
closed_by: null
```

**After closure.** The page drops the row from every open count and moves it to the collapsed closed section, where it appears with its `closed_at` value.